**No format saved. What layout does `/law-student:case-brief` use?**

When no format preference has been captured, the case-brief skill in the anthropics/claude-for-legal law-student plugin uses a default Markdown template. It opens with the case name and cite, then the court and year:

```markdown
## [Case Name], [cite]

**Court:** [court, year]
```

The sections that follow are Facts, Procedural posture, Issue, Holding, Reasoning, Rule and Notes. The Notes section prompts for a dissent worth knowing, whether the case is distinguishable on its facts, and how the professor emphasized it.